**Can I treat `POST /v1/user_profiles` as get-or-create, keyed on my own customer ID?**

No. This Claude API endpoint isn't idempotent, so every call creates a new user profile (the record for one end customer), even when `reference_id`, your own ID for that customer, matches an existing profile. Create each end customer's profile once, before the first request you send with its ID. Onboarding is a common place to do that. Then store the returned ID and reuse it. In Python:

```python
client = anthropic.Anthropic()

profile = client.user_profiles.create(
    external_user_details={"reference_id": "acct-5521"},
)

print(profile.id)  # save this on your customer record
```

Running this code twice gives you two profiles with two different IDs.